**Q: I came across something called Pinegap while browsing Claude plugins. What is it?**

Pinegap is an AI-powered equity research platform, and it has a plugin listing in the Claude marketplace at claude.com/marketplace/plugins/pinegap. The listing carries an "Add to Claude" link, so the plugin can be added to Claude from there. Its tagline reads "AI-powered Equity Research Platform." By the listing's own description, Pinegap supports the fundamental research work of buy-side equity analysts and portfolio managers, and the plugin comes with 18 tools, among them company-profile, market-quote and stock-lookup.